List Plugin Marketplaces is an endpoint of the Plugins API, part of the Claude API. It returns the plugin marketplaces that Plugins live in, newest first, covering both the organization's own marketplaces and its members' personal ones. It is called with a GET request:

```
GET https://api.anthropic.com/v1/organizations/plugin_marketplaces
```

The request has no body, and a basic call passes no query parameters. The Plugins API is available to Claude Enterprise organizations only. Claude Platform (Claude Console) organizations cannot use it, and neither can organizations with HIPAA readiness enabled.